**Does `WithOptions` spin up new connections?**

*I assumed it builds a fresh client with its own pools and have been avoiding it in a hot path. Also, does it exist only on the top-level client?*

Both assumptions are off. In the Anthropic C# SDK, the configuration produced by `WithOptions` reuses the same connection and thread pools as the original. The method is also available on any client or service, so it isn't limited to the top-level `AnthropicClient`. A C# `with` expression is a convenient way to build the changed options from the current ones:

```csharp
var message = await client
    .WithOptions(options =>
        options with { Timeout = TimeSpan.FromSeconds(42) }
    )
    .Messages.Create(parameters);
```

In this snippet `parameters` is a `MessageCreateParams`, and the client or service that you started from keeps its own settings.